A finance engineer named Tomás is building an agent that reconciles accounts across several systems in long chains of tool calls. His manager asks whether moving the data handling into code would actually shrink the number of tokens used, and wants a figure before approving the work.

Anthropic published one in its April 22, 2026 post "Building agents that reach production systems with MCP." The technique is programmatic tool calling, where a Model Context Protocol (MCP) client processes tool results in a code-execution sandbox and passes only the final output to the model. Anthropic's own testing found it cut token usage by roughly 37% on complex multi-step workflows. Tomás should present the number with those conditions attached: it is approximate, it comes from Anthropic's testing, and it applies to complex multi-step work.